**I believe `create-an-asset` in Anthropic's Sales plugin makes landing pages and `forecast` gives best, likely and worst cases. Still true in 2.0?**

Both descriptions fit the earlier behavior, not version 2.0. These are the two retained skills in Anthropic's Sales plugin (anthropics/knowledge-work-plugins) that kept their names but now behave differently.

In 2.0, `create-an-asset` builds customer decks, one-pagers and leave-behinds from your account data, with no made-up numbers. That replaces the landing pages and interactive demos it used to produce.

As for `forecast`, it now writes a narrative organized around commit, best-case and pipeline, instead of laying out best, likely and worst scenarios.